A QA engineer has only ever tried support bots on easy questions, and he wants a small practice queue that mixes easy, risky and misleading cases.

The customer-support breakout in Anthropic's agent-sdk-workshop repository, an exercise in building a tier-1 support agent, has four open tickets. Each represents a different support archetype:

- **T-1047** is a known issue with a documented workaround, and it should be resolvable.
- **T-1048** is an Enterprise SSO (single sign-on) problem. It is probably a common misconfiguration, but a churn-risk customer is involved.
- **T-1049** is a simple self-serve question that should take 30 seconds.
- **T-1050** is an angry billing complaint that looks like a duplicate charge but might not be one.

He can send the agent through the whole mix with the test prompt "Work through all open tickets in priority order."